**Why does the sandbox chart reinstall on GKE begin with `kubectl delete`? I expected one Helm command.**

When GKE has removed `v1alpha1` before a self-hosted Claude Managed Agents environment was switched to `v1beta1`, two things have to go first: the objects that Helm can't update, and Helm's history. The first two commands delete them, and the last two install the chart and restart the deployments:

```bash
kubectl -n cma delete sandboxtemplates,sandboxwarmpools --all
kubectl -n cma delete secret -l owner=helm,name=cma
helm install cma kubernetes/chart --namespace cma -f cma-values.yaml --wait
kubectl -n cma rollout restart deployment
```

Run them from the top directory of your server's release archive, once the cluster stops listing `v1alpha1`. Substitute each environment's own namespace, values files, `--set` options, and Helm release name, which also appears in the `name=cma` selector.